A nurse asked Claude Duet to order one pair of work shoes. The shoes are correct, but her statement shows the payment twice.

A duplicate payment goes to Link Support, at https://support.link.com/topics/link-agent-wallet. Link is the Stripe digital wallet that Claude Duet pays with, and Link Support is the contact for:

- Link account problems
- approval problems
- payment-method issues
- duplicate or incorrect payment amounts
- an unrecognized Link payment
- a payment authorization that remains pending after a failed purchase

Had the shoes arrived late or damaged, or had she wanted to return them, the store would be the contact. Anthropic's Support team is the contact if Claude Duet chose something other than what she requested. Paying with Link is available only in Claude Duet, a research preview for Pro and Max plans in the US, with a US payment method.